**We have a bunch of Managed Agents agents on Bedrock and nobody remembers who made what. Does the API tell me the creator? I'd expect an email address or so.**

It does report a creator, though the example shows an AWS IAM role rather than an email address. Retrieve the agent with the Get Agent (Amazon Bedrock) endpoint of the Claude API beta, `GET /anthropic/v1/agents/{agent_id}`, and read the `created_by` field. In the example response it looks like this:

```json
"created_by": {
  "arn": "arn:aws:iam::111122223333:role/ExampleRole",
  "role_id": "AROAEXAMPLEID",
  "type": "role_actor"
}
```

Here `arn` is the ARN of the role, `role_id` is its ID, and `type` is `role_actor`.